**Who changes sign-in and feedback configuration in Claude**

If a Claude Team or Enterprise organization needs its single sign-on (SSO) or authentication setup changed, or its feedback settings adjusted, an Admin cannot carry out the work, and a User cannot either. Two of the four built-in roles have permission to manage both of these areas, and those roles are Owner and Primary Owner.